**My Ruby client already uses `BetaRefusalFallbackMiddleware`. Can I stack auto-resume on top of it?**

No. In the Anthropic Ruby SDK, `BetaAutoResumeMiddleware`, the beta middleware that finishes turns stopping at `max_tokens`, the server timeout or `pause_turn`, cannot be combined with `BetaRefusalFallbackMiddleware`.

To handle refusals while using auto-resume, use the `fallbacks` request param, where it is available. Two behaviors come with that choice. Fallbacks are not tried once a turn resumes. And with auto-resume on, a fallback model starts the text again instead of continuing it, so text that came before a `fallback` block can be repeated after it.